Picture a chat that begins on Claude Haiku 5.5 and is handed to another model midway, or one that arrives at Claude Haiku 5.5 after starting elsewhere. The Messages API requests that follow the handoff should still carry the full history of the conversation. Developers should also expect that certain handoffs discard the conversation's reasoning. This situation, produced by a router or a fallback, is called a model switch.